`idleCompaction` and `plansDirectory` both belong to Claude Code's memory and context settings. `idleCompaction` can stop Claude Code from compacting a long conversation that you have stepped away from. `plansDirectory` chooses where plan mode writes its plan files. Any settings file may hold them: the user file `~/.claude/settings.json`, the project file `.claude/settings.json`, the local file `.claude/settings.local.json`, or the managed settings an organization deploys.